**We're reorganizing teams. Is it harmless to clear the `team` tag for a week and put it back later?**

Not harmless. Any usage during the week when the project has no `team` value remains untagged in Claude Enterprise reports, and setting the tag again doesn't fill that gap. There's a second trap: if the tag key or the value is archived, you can't set the tag again at all.

If removal is what you want, send the tag key as `null` in an update through the beta Admin API. In Python that's `None`:

```python
import anthropic

client = anthropic.Anthropic()

project_tags = client.beta.organization.apps.projects.tags.update(
    "claude_proj_01KGp4eZNug9ri4kE35RSppq",
    tags={"team": None},
)
```

The response contains the tags that remain on the project.